**0.2 to 0.9 seconds between actions**

A delay of `0.2` to `0.9` seconds between one action and the next is the typical latency claimed in a Claude marketplace listing for an MCP server that connects language models to Windows. Where the delay falls varies with LLM (large language model) inference speed, system load and active applications. The range is the listing's own figure for Windows-MCP.